A research question whose every lookup relies on the previous answer forms one dependent chain. For such work, and for tasks that fit a single context window without a long cost tail, Anthropic's tests on earlier Claude models (the harder BrowseComp set and DeepWideSearch) all favored one model at reduced effort. Outside researchers independently report matching results. The approach that fell behind was the orchestrator strategy, in which that same model delegates pieces to cheaper workers.